A support supervisor remembers that a colleague saved a useful ticket search in Jira Cloud. He wants to find it, read the query behind it, save his own variant, and list his starred overview pages.

A saved search is a filter, and its query is written in JQL, Jira's search syntax. The Jira API reference in the jira-api skill of Anthropic's claude-tag-plugins repository maps each step:

- `GET /rest/api/3/filter/search` finds saved filters.
- `GET /rest/api/3/filter/{id}` reads one filter, including its `jql`.
- `POST /rest/api/3/filter` creates one, with `name`, `jql`, `description` and `favourite` in the body.

The overview pages are dashboards. `GET /rest/api/3/dashboard` lists them, and its `filter` parameter takes `my` or `favourite`. The spelling is `favourite` in both places.